**Q: Someone told me the Agility CMS connector for Claude handles media too, including uploads and removal. True?**

Yes, that's right. The Agility CMS MCP server's media tools, as named in its Claude marketplace listing, include `initialize_media_upload`, `list_media` and `delete_media`. The listing summarizes this part of the workflow as uploading, browsing and removing media, all requested through natural language instead of Agility's admin screens. Removal comes with a safeguard, because deletes on this server require typing `DELETE`. On clients that support MCP elicitation, that prompt renders in the user's own UI, so the AI assistant can't satisfy it on its own.